**`target: "draft-7"` when converting a Zod schema**

`target: "draft-7"` is the setting passed to Zod's `z.toJSONSchema()` so that the result is usable for structured outputs (schema-validated JSON results) in the TypeScript Claude Agent SDK. It makes Zod emit JSON Schema draft-07, the version the SDK validates with. The setting is required because Zod's default target is draft 2020-12, and the SDK rejects any schema that declares a version newer than draft-07.

```typescript
import { z } from "zod";

const FeaturePlan = z.object({ summary: z.string(), risks: z.array(z.string()) });
const schema = z.toJSONSchema(FeaturePlan, { target: "draft-7" });
```